`user.message` is the event type that delivers a user message to a Claude Managed Agents session on Amazon Bedrock through the beta Send Events endpoint, POST `/anthropic/v1/sessions/{session_id}/events`. The event goes inside the `events` array of the JSON request body, and its `content` array in this example holds one text block:

```json
{"events": [{"type": "user.message", "content": [{"type": "text", "text": "Summarize claim 2291."}]}]}
```

The `events` array accepts at most 1000 events, applied in order.